Task, trigger, proactive or reactive behavior, and key responsibilities are the four things to settle before asking Claude to generate a Claude Code plugin agent. An author considers what job the agent handles, when it should be triggered, whether it is proactive or reactive, and what it is chiefly responsible for. These four questions make up the first step, "Describe Your Agent Need", of the AI-Assisted Agent Generation Template in the plugin-dev plugin.